`compaction` blocks hold the summaries that the Claude Messages API writes under threshold compaction (beta `compact-2026-01-12`), and they must be passed back on subsequent requests. They work with prompt caching: add an ephemeral `cache_control` breakpoint to the block within the `assistant` message, and the summarized content is cached for later requests.

```json
{
  "role": "assistant",
  "content": [
    {
      "type": "compaction",
      "content": "[summary text]",
      "cache_control": { "type": "ephemeral" }
    },
    { "type": "text", "text": "Based on our conversation..." }
  ]
}
```